Where a contract's renewal pricing is uncapped, a team should get a quote from an alternative vendor before it loses leverage, and for other renewals the business owner should be asked whether to keep the agreement. Recommended actions like these close a report that first shows one table per urgency band, with columns for counterparty, cancel-by date, renewal date, annual dollar value, owner and notes. That layout is the Mode 2 report template of renewal-tracker, a skill in the commercial-legal plugin of Anthropic's claude-for-legal GitHub repository.